Anthropic's series of posts on multi-agent systems, architectures in which multiple LLM instances run in separate conversation contexts and are coordinated through code, began on January 23, 2026. The opening post focused on the orchestrator-subagent pattern, where a lead agent spawns and manages specialized subagents for specific subtasks. That first entry in the series was titled "Building multi-agent systems: When and how to use them."